**Q: I always understood effort and thinking as independent dials. So what does a valid `max`-effort request to Claude Opus 5 look like if I'd rather skip thinking?**

There isn't one, because the two settings are linked at the top of the range. With thinking off, Claude Opus 5 stops at `high` effort, and so do Claude Sonnet 5.5 and Claude Haiku 5.5. The levels `xhigh` and `max` need adaptive thinking on these three models. A valid Claude API request for `max` includes:

```json
{
  "thinking": {"type": "adaptive"},
  "output_config": {"effort": "max"}
}
```

Leaving `thinking` out entirely also gives you adaptive thinking. If skipping thinking matters more than the effort level, stay at `high` or lower, since anything above that with thinking off returns a 400 `invalid_request_error`.